Porting a multi-customer application from the Claude API to Amazon Bedrock, Vertex AI or Microsoft Foundry leaves one piece behind: customer registration. None of the three platforms offers a way to create the records that attribute requests to end customers. Those records, called user profiles, have to come from a Claude API organization, or, when the traffic runs on Bedrock or Vertex AI, optionally from an organization on Claude Platform on AWS. The missing endpoints are `/v1/user_profiles`. Sending the resulting IDs also requires linking the cloud account first, and on Foundry it is limited to deployments hosted on Anthropic.